**Q: Trigger phrases for the morning-note skill in anthropics/financial-services?**

There are six, listed in the description field of the skill's SKILL.md:

- "morning note"
- "morning meeting"
- "what happened overnight"
- "trade idea"
- "morning call prep"
- "daily note"

The skill is part of the earnings-reviewer agent plugin in Anthropic's anthropics/financial-services repository. It drafts short notes on overnight developments, trade ideas and key events for the stocks an analyst covers, in the 7am morning meeting format. Because of that list, a request does not have to name the note itself: asking "what happened overnight" or asking for a "trade idea" is also a listed trigger.